**Four levels deep: the Zoom Video SDK for Web hierarchy**

Four levels, numbered 0 through 3, make up the object hierarchy of the Zoom Video SDK for Web, as the Zoom plugin for Claude lays it out in its "Singleton Hierarchy: Navigation Guide". The deepest one, Level 3, describes a participant through the `Participant` object. One step up, Level 2 is shared by the feature clients and the main media interface, `Stream`. Above them, Level 1 is the root singleton `VideoClient`, and the top of the tree, Level 0, is the default export: the global `ZoomVideo` module.

```
Level 0: ZoomVideo
Level 1: VideoClient
Level 2: Stream and feature clients
Level 3: Participant
```